# Worked Example: Ten Evidence Questions

Suppose a student preparing for the bar uses the law-student plugin from Anthropic's claude-for-legal repository, with Evidence as a bar prep subject. The student calls the plugin's `session` skill:

```
/law-student:session Evidence 10
```

**Looking at past results.** The skill loads `~/.claude/plugins/config/claude-for-legal/law-student/study-plan.yaml`, provided the file exists. It reads the `session_history` for Evidence and uses it to weight subtopics toward those where this student has been weak.

**Choosing a method.** No flag was given, and `--mbe` is the default for bar prep subjects. The `bar-prep-questions` skill is therefore loaded, and ten MBE-style questions are run under its "Jurisdiction handling" section. Every question carries one of two labels, `[UBE/majority]` or `[state-specific]`.

**Working through the set.** The skill tells Claude to ask a single question at a time. Each answer is followed by an explanation of why it is right or wrong. Where jurisdictions diverge, Claude is also to flag the body of rules involved.

**Reading the report.** Assume the student gets seven right. The report shows the score in the form X/N with a percentage, here 7/10 (70%). It lists the three missed questions with their subtopic tags, names the subtopics that were weak in this session, and states what the study plan now recommends next. A comparison with earlier Evidence sessions is conditional: the pattern versus prior sessions appears only if the history holds 2 or more of them. A student with one earlier Evidence session on record would not see that line.